**Q: Claude Tag keeps saying no session is running when I try to toggle fast mode. What am I doing wrong?**

Check which reply you got. A session is what Claude works from in a Slack thread or, in some channels, at the top level.

`No session is running in this channel.` appears when you run `!fast` at the top level of a channel without its own session. Run it in a thread instead.

`No session is running here, so there is nothing to switch.` appears when you run `!fast off` in a thread where Claude has no session. If you enabled fast mode at the channel's top level, send `@Claude !fast off` at the top level too, not under Claude's confirmation. Otherwise do nothing, because a new session in that thread starts at standard speed.